**Requests to match in bulk or to send a payment**

Someone working in TRES might ask Claude to match many transactions against many invoices or bills at once, or to send a payment with `sendBillPayment` or `sendInvoicePayment`. Both requests call for a polite redirect. Many-to-many matching has no support yet, and payment sending belongs to a different workflow. These limits appear in the out-of-scope list of `tres-invoice-bill-matching`, the TRES Finance plugin skill for matching ledger transactions to invoices and bills held in an ERP.